# Requirements specification: an endpoint for Inference hooks verdicts

This specification covers the AI security server, the HTTPS service that a Claude Enterprise organization or its security vendor runs so that Inference hooks can obtain an allow or deny verdict before inference.

**R1. Transport.** The server accepts an HTTPS `POST` at the endpoint the organization has configured and reads the conversation transcript from the request body.

**R2. Sender verification.** The server verifies the Standard Webhooks signature to confirm that Anthropic is the sender. Requests carry that signature once the organization has generated its signing secret.

**R3. Inputs.** For prompts and tool calls, rules may draw on what those frames (the payloads sent for a check) contain: message text, tool calls and their results, and text extracted from attachments. No rule may depend on a system prompt, raw file bytes or raw image bytes, since these frames never include them.

**R4. Allow.** To let a request proceed, the server returns this JSON object:

```json
{"action": "allow"}
```

**R5. Deny.** A deny verdict places its user-facing reason in the `deny_reason` field. The user's blocked-by-policy message shows that reason first. After it comes the standing message written by administrators, for example whom to contact or where to request an exception. Where no standing message is configured, a built-in default tells the user to contact their administrators.

**R6. Latency.** The verdict must arrive within the verdict timeout, which the organization sets and which is 5 seconds by default.

**R7. Failure.** A late answer, an error or an unreachable server produces no verdict. The organization's failure handling setting then decides the outcome: the request is blocked, or it goes ahead uninspected.